**Comparing the ways to measure change over time**

A statement about growth needs both a reference period and a formula. The statistical-analysis skill in Anthropic's Data Analyst plugin lists options for each.

*Reference periods*

| Comparison | What the skill says |
|---|---|
| Week-over-week (WoW) | Compare to same day last week |
| Month-over-month (MoM) | Compare to same month prior |
| Year-over-year (YoY) | Gold standard for seasonal businesses |
| Same-day-last-year | Compare specific calendar day |

*Formulas*

| Growth rate | Formula |
|---|---|
| Simple growth | (current - previous) / previous |
| CAGR | (ending / beginning) ^ (1 / years) - 1 |
| Log growth | ln(current / previous) |

Simple growth and log growth both take a current and a previous value, and the skill notes that the log form is better for volatile series. CAGR differs in taking a beginning value, an ending value and a number of years. As an illustration, a hypothetical metric that moves from 100 to 121 over two years has simple growth of 0.21 and a CAGR of 0.10.

Seasonality, the presence of periodic patterns, affects which reference period is safe. To detect it, the skill has Claude plot the raw time series and inspect it visually before anything else, then compute averages by day of week to look for a weekly pattern and averages by month of year to look for an annual cycle. Its instruction for comparing periods is to always rely on YoY or same-period comparisons, which avoids conflating trend with seasonality.